**Troubleshooting: member and workspace changes in the Claude Console**

These entries cover surprises when administering Claude Platform workspaces, the divisions of an organization that hold separate projects or teams.

**A person removed from one workspace vanished from the organization.**
The **Workspace** dropdown on the Members page (`platform.claude.com/settings/members`) was probably set to **All**. In that state, **Remove member** takes the person out of the entire organization. For a removal from a single workspace, first select that workspace in the dropdown. Then open the **More actions** menu (three dots) at the end of the member's row, choose **Remove member**, and click **Remove**.

**A member cannot be removed from a workspace.**
Check the member's organization role. Organization admins and organization billing members stay in workspaces while they hold those roles.

**A workspace will not accept a new name.**
Confirm that it is not the default workspace, which every organization has and which cannot be renamed, archived, or deleted. For other workspaces, select the workspace from the list, open **More actions**, choose **Edit details**, update the name or color, and save.

**The Console is showing a different workspace than intended.**
Go to a page that belongs to a workspace, such as Files (`platform.claude.com/files`), and choose the right one with the workspace picker in the sidebar.

**Nobody can sign in to Claude Code through Console billing.**
Find out whether the Claude Code workspace was archived. Anthropic creates that workspace automatically for Claude Code traffic, and archiving it disables this sign-in route for the organization's members.